**For an internal dashboard I need to show what state a Managed Agents session is in and what it has used. Is there a single call for that in the TypeScript SDK, or do I have to work it out from events?**

One call covers it. `client.beta.sessions.retrieve`, in the SDK's beta namespace, takes a session ID and returns that session's details, which include `status` and `usage`:

```typescript
import Anthropic from "@anthropic-ai/sdk";

const client = new Anthropic();

const session = await client.beta.sessions.retrieve("sesn_011CZxAbc123Def456");
console.log(session.status, session.usage);
```

Replace the sample ID with the `session.id` you received from `client.beta.sessions.create`. Your dashboard can read `session.status` for the state column and `session.usage` for the usage column from the same returned object.